Out of habit, the developer of a furniture-auction catalog writer is about to create a new Azure resource in the region the company always picks, then look for Claude afterward.

The order should be reversed. For Claude in Microsoft Foundry, the resource, which holds security and billing configuration, has to be in an Azure region where the chosen model is available, so the model's regions get checked first. In the Foundry portal there are then three routes: select an existing Foundry resource, create one, or create a Foundry project, which creates a resource along with it.

The resource name is worth noting, since it replaces `{resource}` in the API endpoints:

```
https://{resource}.services.ai.azure.com/anthropic/v1/*
```

To restrict network access, the resource can also be added to a private network through Azure Virtual Network.